The `stakeholder-summary` skill in the commercial-legal plugin of Anthropic's claude-for-legal repository includes a note on tone for summaries of contract reviews. It claims that "Stakeholders remember two things about legal: did it block me, and did it make sense," and it describes itself as how legal makes sense. Its instruction to Claude on voice is to write as if explaining the contract to a smart colleague over coffee, and to avoid sounding like a memo to file.